When a genetic screen stalls, a researcher has options besides troubleshooting without end. A bigger set of candidates can be printed and tested because DNA synthesis has become cheaper, AlphaFold models can be used to look for similar folds, or the computational analysis can be rerun on a larger genome dataset. These three alternatives make up the illustrative example of a decision point in Decision Tree Navigation, Skill 5 of the scientific-problem-selection skill in Anthropic's bio-research plugin.